Lattice is the first capability that Strand AI makes available through its connector for Claude. Its input is a routine H&E histology slide. Its output is a prediction of spatially resolved protein-marker channels, which Strand AI also describes as virtual multiplex immunofluorescence. The channels are predicted from the slide by the model, and the connector is for research use only.